Python SDK releases before 1.2.0 and TypeScript SDK releases before 0.122.0 are typed to the beta response shapes of the Claude Skills API, the ones returned with the `skills-2025-10-02` header. The same holds for Go before 1.68.0, Java before 2.59.0, PHP before 0.45.0, Ruby before 1.67.0, and C# before 12.44.0. Code that depends on those types should remain on such a release until it has been migrated. Requests that send the header keep working in the meantime.